An IDE extension that sets itself up when given only a domain, a client or registry that crawls domains to assemble an ecosystem-wide index of servers, and an interface that shows server details without opening every advertised endpoint all need static metadata about Model Context Protocol servers. SEP-2127 (created 2026-01-21) labeled these cases autoconfiguration, automated discovery and reduced latency, and the format that enables them is the MCP Server Card.